**Where an agent's top-level system prompt comes from**

The baseline instructions of an agent in Claude Managed Agents (beta) are part of its definition. Context sent later in a `system.message` event is appended to the session's system context and never takes the place of that top-level prompt. To set the prompt, fill in the definition's `system` field. Ruby developers write it with a trailing underscore, `system_`, while the C# and Go SDKs capitalize it as `System`.